A developer on a wedding-seating planner has shaped the successful output of his `ant` CLI commands the way he likes, and now wants the same control for the times when the Claude API rejects a request. Error responses have their own pair of global flags. `--format-error` works like `--format`, choosing the output format, and `--transform-error` works like `--transform`, filtering or reshaping with a GJSON path (an expression that selects parts of JSON). Both apply to error responses.

```bash
ant beta:agents retrieve --agent-id agent_01... \
  --format json \
  --format-error yaml
```

In this command a successful lookup prints as indented JSON, and an error response prints as YAML. To keep only part of an error, he adds `--transform-error` with a path written against the error response, separate from any `--transform` path used for a success.